Before installing anything for his sister's hair salon, Teo, who looks after her computers on weekends, wants to know what outside service the new tool will talk to. He is looking at Beauty Salon CRM by MakeBox, a plugin in the Claude marketplace. Its "What's included" list answers him: the plugin contains a connector named Makebox Ghl, and that connector connects to this address:

```
mcp.makebox.ai
```

The plugin is not a CRM (client and appointment system) of its own. It works with a CRM connected through MakeBox, which can be MakeBox CRM or the salon's own GoHighLevel. Teo can tell his sister that the included connector, Makebox Ghl, points to mcp.makebox.ai, and that she still needs one of those two CRMs.